Librarians catalog donated books with a terminal tool that submits message batches to the Claude API. They want to review past batches in groups, with a divider printed after each group of 20. Looping over one continuous run of items hides where each group ends.

List methods in the Claude API are paginated, and the Anthropic TypeScript SDK lets a developer request a single page at a time. Awaiting the list call returns a page object. Its items are in `page.data`, `page.hasNextPage()` says whether more remain, and `page.getNextPage()` fetches the following page.

```typescript
let page = await client.messages.batches.list({ limit: 20 });
console.log(page.data);

while (page.hasNextPage()) {
  console.log("-----");
  page = await page.getNextPage();
  console.log(page.data);
}
```

The first page is printed before the loop starts, because the loop begins by moving to the next one. When page boundaries don't matter, `for await ... of` on the list call fetches pages automatically.